Ingrid spends most of her week reviewing pull requests. She built a `code-reviewer` subagent, a named agent with its own system prompt, tool restrictions and model, yet she still opens each Claude Code session by pasting in review instructions, because the main conversation doesn't use that configuration.

The `agent` setting removes the pasting. It runs the main thread as a named subagent, which means Claude Code applies that subagent's system prompt, tool restrictions and model to the session itself:

```json
{
  "agent": "code-reviewer"
}
```

The key has a second effect that she should expect: it also sets the default agent for sessions she dispatches from `claude agents`. On a day when she needs a different agent, the `--agent` flag takes precedence over the setting for that one session.